Choosing between a smaller and a larger model for each task puzzles a revenue operations manager building her first group of agents. Shahboz Ibragimov, an Anthropic business development representative in Japan, noted that once an agent's job is well defined, it may not need the most capable model. As of his October 16, 2026 post on Claude Managed Agents, Furiwake (lead routing) and Shoudan (Salesforce updates) ran on Sonnet, the smaller model, because they follow a written rulebook. Sabaki (lead triage), Nokori (meeting summaries and follow-ups) and the coordinator ran on Opus, the larger model, because their work needs more judgment. He said the coordinator needs it most, since it edits the other agents' instructions and one bad edit would reach every agent.